**Q: No Learning Commons Knowledge Graph connection. Does `k12-lesson-plan-creation` still write a math lesson?**

Yes. When the Knowledge Graph is not connected, this skill from the GitHub repository anthropics/k12-teacher-skills instructs Claude to draft the math lesson from best knowledge and to add a footer with this exact wording:

*"Generated without the Learning Commons Knowledge Graph. Standards and misconceptions reflect general best practice."*

That path applies only when there is no connection. If the Knowledge Graph is connected, the skill requires the calls before drafting and treats skipping them as a critical failure.